**Timeline: from a job change to a row in a Common Room watchlist report**

The watchlist skill, found in the partner-built Common Room plugin in anthropics/knowledge-work-plugins, reports on champions who joined a new company. The events behind such a report are spread over time.

**The role starts.** A champion begins at a new company. Common Room's `jobChangeDate` field refers to this month.

**The move is detected.** This often happens weeks or months afterwards. `jobChangeDate` does not record the time of detection.

**The query runs.** Because of that lag, the skill's job-change query reaches back 90 days, while the default window for the watchlist is the last 7 days.

**The report is written.** Under the heading "Watchlist — [window]", the move appears in the "Champion moves" table, whose columns are contact, from, to, new title, role started, fit and next step. Claude is told to phrase the date as "role started [Month YYYY]", to put the newest move first, and never to describe a move as new or recent. The table sits between two other parts. Above it is "Act on these", with columns for account or contact, what changed, when, why it matters and next step. Below it is "Also changed", which gives one line to each account with a smaller change.

**The report closes.** A "No change" line counts the accounts and champions that stayed the same. It is left out when any query hit the 50-row cap, since the count can't be worked out in that case.

**A later run starts.** Nothing records when the last run happened. The prompt of a scheduled task can list the moves already reported, and later runs then skip them.